Checking OAuth before submitting a Zoom Marketplace app takes five steps. The developer first generates the auth URL, then finishes authorization by hand in a browser and verifies that the tokens were stored. Step four tries an API call for a test account through `ZoomAPIClient`, a per-account client class, and step five simulates a `meeting.started` webhook:

```javascript
// 4. Test API calls
const client = new ZoomAPIClient(testAccountId);
const users = await client.getUsers();
console.log('Users:', users);

// 5. Test webhook handling
await simulateWebhook('meeting.started', testPayload);
```

These lines belong to `testOAuthFlow()` in the Marketplace Publishing & ISV Guide of the partner-built Zoom plugin, in Anthropic's knowledge-work-plugins GitHub repository.